Knowing that an asynchronous Claude batch is complete is different from knowing how one prompt inside it fared. The first question concerns the whole batch, and the Message Batches API answers it in the `processing_status` field, for instance `"ended"` on completion or `"canceling"` following a cancellation. The second question concerns a single request, and TypeScript code finds that answer in `result.result.type` on the request's result.